**Our Claude calls are failing with key errors, but there's no webhook and no email from Anthropic. A friend at another company is seeing the same thing. Is our endpoint broken?**

Not necessarily. When customer-managed encryption keys at several organizations start to fail at about the same time, you might miss `external_key.failed`, `external_key.recovered` and the emails, because the cause might be Anthropic or a cloud provider.

Organization webhooks (beta, Claude API) shouldn't be your only signal for key health. Add two more:

- Alert on the Messages API errors `cmek_key_disabled`, `cmek_key_network_blocked` and `cmek_key_unreachable`. The first two mean your key management service refuses Anthropic, and the third means Anthropic can't reach it.
- Catch up on missed events at a regular interval.